If a user is removed from a Zoom account, their token no longer has an owner and re-authorization is required; Zoom signals this with error 4735. A revoked token should be replaced by the most recent one from the latest authorization, which clears error 4741. A mismatch between token scopes and client scopes shows up as an invalid refresh token, error 4711. The Zoom plugin's zoom-oauth skill (anthropics/knowledge-work-plugins) gives these three explanations in its table of common error codes.